**Day two, and `oauth_conditional_access` returns the same `review_due` as yesterday. I expected "Look into" again from our Compliance API Security posture check. Why does it come out Expected?**

Yesterday's placeholder changed the comparison. On run 1 your SIEM held nothing for the control while the endpoint showed an `attestation`, so it fit row 10 of the decision table and you stored a placeholder. On run 2 the table reads that placeholder as an `attested` activity at the same `attested_at`. An equal time with `state` `review_due` fits row 5, whose verdict is Expected: the attestation is not in effect. Act once on `review_due`, without waiting for an activity.